Bea runs a children's story hour online and would like the kids shown in round bubbles while she appears with her background removed. She asks which frame shapes are possible.

The Zoom Layers API offers six cutout shapes for a participant's video, passed as `cutout` to `drawParticipant`. The Zoom plugin's guide in Anthropic's `knowledge-work-plugins` repository lists them with version requirements:

- `"person"` applies AI background removal (v5.9.3+).
- `"rectangle"` is a rounded rectangle (v5.11.0+).
- `"standard"` is full uncropped video with squared corners (v5.11.3+).
- `"circle"` is a circle (v5.11.3+).
- `"square"` is a square with rounded corners (v5.11.3+).
- `"verticalRectangle"` is a vertical rectangle with rounded corners (v5.11.3+).

According to the guide, all of them have 30px rounded corners except `"standard"`. Bea's app would use `cutout: 'circle'` for the children, which needs v5.11.3+, and `cutout: 'person'` for her.